A client relationship manager remembers a target company's logo as "sort of dark blue" and suggests simply using that for the slides. The fsi-strip-profile skill, part of the investment-banking plugin in Anthropic's anthropics/financial-services repository, rules that out for strip profiles, the company profiles used in pitch books and client presentations. It tells Claude that it must research the company's actual brand colors via web search before creating slides, and must not guess or assume them. If brand guidelines are provided, they are followed. The skill's other formatting rules cover text: titles are left-aligned and in title case, not ALL CAPS, and fonts stay consistent everywhere, including inside tables. If the manager has the company's brand guidelines, sharing them gives Claude something definite to follow.